Beekeepers in a regional association ask a chat assistant about hive diseases, and in July 2025 its developer wanted every answer to point back to the association's own articles. The assistant used retrieval-augmented generation (RAG): a lookup tool found relevant passages and handed them to Claude.

The Claude Platform feature for this job was search result content blocks, which Anthropic launched in beta on July 3, 2025 to give RAG applications natural citations. With that launch, a tool could return search results carrying proper source attribution, and Claude automatically cited those sources in its responses. During the beta, the developer enabled the feature by sending this beta header value with each request:

```
search-results-2025-06-09
```

The lookup tool then returned its passages as search results. The header requirement ended on the Claude API and Vertex AI on August 8, 2025.